**HubSpot `get_crm_objects` and `query_crm_data`**

`get_crm_objects` is a HubSpot tool that accepts explicit object IDs only, so the connector notes in Anthropic's small-business plugin send list or filter queries to `search_crm_objects` first. `query_crm_data` has one required parameter, `sql`, which holds a HubSpot-dialect query: one object type per query, no JOINs, and `hs_object_id` as the id. Free text, or any other parameter name, fails with a raw "Missing required field" error that does not say which field. The notes say to call `tool_guidance` first and to confirm property names with `search_properties`.